**Surely listing the same tools in a different order can't affect Claude's prompt cache? The content is identical.**

It can. Prompt caching in the Claude API is a prefix match on bytes, and it does not judge whether two requests mean the same thing. A change to any byte anywhere in the prefix invalidates everything after that point, and reordered tools are changed bytes.

Three architectural measures address this. Freeze the system prompt so that its text stays the same between requests. Send tools in a deterministic order. Place volatile content with care, since a value like `Date.now()` or a UUID in the system prompt alters the prefix on every call.

In the TypeScript SDK, check `response.usage.cache_read_input_tokens`. If it stays at zero across repeated requests that should share a prefix, something is silently changing those bytes.